**Am I right that the dedicated Zoom Docs MCP server in the Zoom plugin should show `create_file_with_content` and `get_file_content`?**

That's correct. For the dedicated Zoom Docs server, the Zoom plugin's zoom-mcp runbook tells you to confirm that your client can see exactly those two tool names, `create_file_with_content` and `get_file_content`. This confirmation is part of the tool discovery step in the runbook's preflight checklist.

The runbook lists them separately from the tools it expects for the main Zoom MCP server, which are `recordings_list`, `search_meetings`, `get_meeting_assets` and `get_recording_resource`.